**`github_token` in Claude Code Action**

`github_token` is the user-provided input for GitHub authentication in Claude Code Action (anthropics/claude-code-action). When it is given, it takes priority over the GitHub App OIDC token, which is the default. Token setup lives in `src/github/token.ts`. Two other inputs, `claude_code_oauth_token` and `anthropic_api_key`, play no part in this priority order, because they are for the Claude API and not for GitHub.